**What does a tool object look like for the C# tool runner?**

*I'm new to the Claude C# SDK. I want the SDK to call my code whenever Claude asks for a tool. What do I build?*

Build a `BetaRunnableTool` for the tool runner, the beta SDK helper that runs tools and handles the request/response cycle. It has three parts: a `Name`, a `Definition` (a `BetaTool` holding `Name`, `Description` and `InputSchema`), and a `Run` delegate that executes when Claude calls the tool. In this example the same name appears on the outer object and the inner `BetaTool`.

```csharp
using System.Text.Json;
using Anthropic.Helpers.Beta;
using Anthropic.Models.Beta.Messages;

var getWeatherTool = new BetaRunnableTool
{
    Name = "get_weather",
    Definition = new BetaTool
    {
        Name = "get_weather",
        Description = "Get the current weather in a given location.",
        InputSchema = new InputSchema
        {
            Properties = new Dictionary<string, JsonElement>
            {
                ["location"] = JsonSerializer.SerializeToElement(new { type = "string" }),
            },
            Required = ["location"],
        },
    },
    Run = (toolUse, _) => Task.FromResult<BetaToolResultBlockParamContent>(
        $"Weather in {toolUse.Input["location"].GetString()}: 20°C, sunny"),
};
```